**How a Claude API organization records a trusted OIDC provider**

When an organization trusts an outside OIDC identity provider for the jwt-bearer grant defined in RFC 7523, the Claude API keeps a record of that provider. The record holds an `issuer_url`, and a JWT's `iss` claim has to be identical to that value; an approximate match is not enough. An example value is `https://token.actions.githubusercontent.com`. This record is called a federation issuer. In API responses it appears as the beta object `BetaFederationIssuer`, with `"federation_issuer"` in its `type` field.